**`setup.skip` on Argo CD**

`setup.skip` is the value to change when rerunning setup for a Claude Enterprise MCP tunnel deployed with Argo CD. Set it as follows, then start a full sync:

```yaml
setup.skip: false
```

If the install uses your own certificate authority (CA), set `setup.skip` back to `true` afterward. For a research preview tunnel in claude.ai, these steps apply only on release 3.0.0 or later.